Values and Clause are the first two fields of a paging-log entry in Anthropic's On-Call Kit (anthropics/oncall-kit), where each entry records one page or no-page decision. Values holds the observed measurement and how long it was sustained, set against the threshold. Clause names the paging-table row that tripped or the exemption that applied. The template shows them like this:

```
- Values: {{error rate 3.4%, sustained 7 min (threshold >2% / 5 min)}}
- Clause: {{which paging-table row tripped, or which exemption applied
  ("deploy window 10:00–10:20 — exempt")}}
```